Prompt caching is already on for an appliance-repair company's agent, yet each request still carries oversized technician photos and a pile of tool definitions it seldom uses. The next free saving on Claude Platform is input trimming: resize the images, and mark spare tool definitions `defer_loading` so they sit behind tool search.

In Anthropic's Claude Sonnet 5 triage measurement of August 19, 2026, trimming took 26% off the 20-issue job's caching-only cost of $0.57 USD a run, and 21% off the long job's $1.38 USD. Against the 20-issue job with caching off, at $3.36 USD, caching and trimming together saved 88%.

The trimming costs are three-run means from the responses' usage fields at Claude Sonnet 5's list prices, with cache writes at $2.50 USD and cache reads at $0.20 USD per million tokens. The cache read price differs by model.